# How to write cautious server values for a first run of self-hosted Claude Managed Agents 0.20.0 on Kubernetes

Edit the copy of `cma-server-values.yaml` that belongs to the new release. Server settings sit under `server.config`, while chart values sit outside it.

```yaml
release: 0.20.0
server:
  config:
    workflows:
      enabled: false
  resources:
    limits:
      memory: 4Gi
```

1. **Turn dynamic workflows off.** Release 0.20.0 enabled them by default. Once a single workflow has run, the only rollback is restoring a backup, and writes made after that backup are lost. Keep `workflows.enabled` at `false` until you're sure you'll stay on 0.20.0.

2. **Choose a memory limit.** If a quota or policy caps memory, each server must be allowed 6 GiB or it doesn't start. The `4Gi` line above is the alternative: it retains the old limits on memory and on session size. Leave it out if you allow 6 GiB.

3. **Omit `skills.store` for now.** This setting keeps skills in a bucket. After your servers have run with it, 0.18.0 and earlier no longer start on your database.

4. **Prepare before enabling workflows.** One run can start as many as 1,000 agents. An agent whose `multiagent` type is `multiagent_20261001` can begin a run without anyone asking. If such agents exist, their first run could close the easy rollback path unannounced. Limit what a run spends whenever workflows are left on.